Should a new principal investigator tell her first students that setbacks are rare bad luck, or that they should be expected? She wants an honest message that does not discourage them.

The Adversity Response Planning skill in Anthropic's Bio-Research plugin takes a two-part position: adversity is both inevitable and opportune. It is inevitable, the skill says, because almost every project suffers an existential crisis or a sharp turn. It is opportune because two valuable outcomes are possible. The first is to fix the problem and upgrade the project at the same time. The second is to develop the skill of reasoning your way out, which the skill calls the best growth opportunity. Following that view, she can tell her students to expect a crisis and, when it arrives, to aim for both outcomes.